**AWS credentials instead of an Anthropic API key for telemetry updates**

No Anthropic API key appears in the Claude Platform on AWS example for updating a telemetry destination. Where the direct Claude API call sends the key as a bearer token, the AWS call proves its identity with an AWS access key pair and a SigV4 signature that curl computes. The signature is scoped to the region in `$AWS_REGION` and to a service whose name is `aws-external-anthropic`. Two curl options do the work:

```bash
--aws-sigv4 "aws:amz:$AWS_REGION:aws-external-anthropic" \
--user "$AWS_ACCESS_KEY_ID:$AWS_SECRET_ACCESS_KEY"
```